Activity recording in Anthropic's Compliance API starts when the API is first enabled for an organization. It is not retroactive, and activity from before enablement is not backfilled into the Activity Feed. Access Transparency events are the exception. For an organization enrolled in Access Transparency, those events are recorded even while the Compliance API is off, so the feed can include some that predate enablement.